A short visible answer from the Claude API can take longer than its length suggests if the model thought before writing it. A developer estimating the wait from the displayed text alone would undercount, because undisplayed thinking adds to the output tokens just as displayed thinking does. The rate at which a response is delivered from first token to last counts that thinking as well; this rate, in tokens per second, is the measure called output speed (OTPS).